# Comparison: creating, archiving and deleting four resource types

Agents, sessions, environments and vaults on Claude Models on Google Cloud (Anthropic managed) have similar lifecycles, each step guarded by one Google Cloud IAM permission.

| Resource | Create | Archive | Delete |
| --- | --- | --- | --- |
| Agent | `agents.create`, `POST /v1/agents` | `agents.archive`, `POST /v1/agents/{agent_id}/archive` | Not possible |
| Session | `sessions.create`, `POST /v1/sessions` | `sessions.archive`, `POST /v1/sessions/{session_id}/archive` | `sessions.delete`, `DELETE /v1/sessions/{session_id}` |
| Environment | `environments.create`, `POST /v1/environments` | `environments.archive`, `POST /v1/environments/{environment_id}/archive` | `environments.delete`, `DELETE /v1/environments/{environment_id}` |
| Vault | `vaults.create`, `POST /v1/vaults` | `vaults.archive`, `POST /v1/vaults/{vault_id}/archive` | `vaults.delete`, `DELETE /v1/vaults/{vault_id}` |

Every permission in the table belongs to `roles/claude.user` and `roles/claude.admin` only. So do the update permissions: `agents.update` (`POST /v1/agents/{agent_id}`), `environments.update` (`POST /v1/environments/{environment_id}`), `sessions.update` and `vaults.update`.

Agents are the exception in the table. An agent can be archived but not deleted, so archiving is the way to retire one.

The session archive permission reaches further than its row shows. `sessions.archive` also authorizes `POST /v1/sessions/{session_id}/threads/{thread_id}/archive`, which archives one thread of a session.

`roles/claude.viewer` takes no part in these lifecycle steps, but it can observe them. It holds `sessions.list` (`GET /v1/sessions`), `environments.list` (`GET /v1/environments`) and `vaults.list` (`GET /v1/vaults`), along with `environments.get` and `vaults.get`. If a Viewer tries any route in the table, Google Cloud answers with HTTP 403.